**Archive Federation Issuer**

Archive Federation Issuer is the Claude API operation that archives a federation issuer. It is a POST request to the issuer's path with `/archive` appended, and `{federation_issuer_id}` stands for the ID of the issuer concerned.

```
POST /v1/organizations/federation_issuers/{federation_issuer_id}/archive
```

Like the create, list, get and update operations for federation issuers, it requires an OAuth access token with the `org:admin` scope and does not accept Admin API keys.